The catalog app of a public library sends every request without a login cookie to its sign-in page with a `302`. The new route for agent notifications inherited that rule, and after the very first notification no others came.

Claude Managed Agents webhooks (beta) treat the response status as the acknowledgment. Any `2xx`, such as 200 or 204, confirms the delivery, and every other response counts against the endpoint. Anthropic never follows redirects: a `3xx` disables the endpoint immediately, on the first attempt, with the reason `auto-disabled: endpoint URL returned a redirect (3xx)`. Other failures are retried.

The library exempts the route from the login redirect, verifies the signature instead, and ends its Python Flask handler like this:

```python
return "", 204
```

It then re-enables the endpoint in the Claude Console.